A freelance developer has built a server that lets AI applications cancel orders in a small online shop, and it is about to go on a public URL. Anyone who finds the address could call it. Her plan was to invent a password scheme of her own.

The Model Context Protocol (MCP) already defines authorization for this. It secures access to the sensitive resources and operations that an MCP server exposes, so that only permitted users reach its endpoints. That fits a server handling user data or administrative actions, such as cancelling orders.

MCP authorization follows OAuth 2.1 and works with any authorization or identity system that meets its requirements. If the shop's current login system meets them, she can use it to issue tokens. The OAuth flow applies to MCP servers on HTTP-based transports, and the full requirements are in the MCP Authorization specification.